**zoom-meeting-sdk-windows: sample repositories**

The zoom-meeting-sdk-windows skill, from the partner-built Zoom plugin in anthropics/knowledge-work-plugins, points to two Zoom sample repositories on GitHub. The first, meetingsdk-windows-raw-recording-sample (https://github.com/zoom/meetingsdk-windows-raw-recording-sample), holds official raw data capture samples. The second is listed as meetingsdk-windows-local-recording-sample and covers local recording with Docker. Its link goes to a slightly different name, https://github.com/zoom/meetingsdk-windows-local-recording-container-sample.